**My runner caught a response served by a different model than I requested. Record the case as failed in the results?**

Log it in `errors.jsonl`, not `results.jsonl`. In the `/claude-api build-eval` layout, a served-model mismatch is one of five failures that yield no scorable output. The others are API errors that persist after retries, tool exceptions, hitting the wall-clock ceiling and grader crashes. Each failed attempt gets one line with its failure class, its retry count and, if the call completed, its `model` and `usage`.

A row in `results.jsonl` would do two kinds of damage. It would occupy the `(case, rep)` key, meaning the case and repetition pair that resume checks, so resume would skip that case forever. It would also count a plumbing problem as a model failure.